# How Organizations Govern Claude Code in Claude Desktop

Claude Code runs inside the Claude Desktop app as the **Code** tab. An organization on a Team or Enterprise plan has three instruments for shaping how the app behaves: controls in the admin console, managed settings files, and device management policies.

The admin console holds the broad switches. At https://claude.ai/admin-settings/claude-code, the **Desktop** toggle decides whether members may use Claude Code in the desktop app at all. Two further toggles, **Cloud sessions** and **Remote Control**, enable or disable those features for the whole organization. Some administrators also see **Mobile simulators**, which shuts off the iOS Simulator pane together with Claude's simulator tools.

Enterprise organizations with HIPAA enabled begin from a different position. **Desktop** starts off there, and applying the HIPAA configuration can switch it off as well; an Owner is the person who can turn it on. **Cloud sessions** and **Remote Control** start off too. With the HIPAA configuration applied, an Owner can enable those two once the organization has the unified HIPAA configuration.

Managed settings provide finer control. They are keys that apply to Claude Code sessions in Desktop and take precedence over both project settings and user settings. An administrator normally has two delivery routes, the organization's managed settings file or a remote push through the admin console. Certain keys follow a rule of their own. Desktop ignores `sshHostCommands` when it arrives in server-managed settings, for example, and `managedMcpServers` travels through Desktop's device management policy or a Claude apps gateway policy.